**Q: Need to rename a telemetry destination. We're on Google Cloud (Anthropic managed). Full curl?**

Start from this pattern for the Claude API's Update a Telemetry Destination endpoint:

```bash
curl https://claude.googleapis.com/v1/projects/$ANTHROPIC_GOOGLE_CLOUD_PROJECT/locations/global/claudeOrganization/invoke/v1/organizations/telemetry_destinations/$DESTINATION_ID \
    -H 'Content-Type: application/json' \
    -H 'anthropic-version: 2026-10-21' \
    -H "Authorization: Bearer $(gcloud auth application-default print-access-token)" \
    -d '{}'
```

Set `ANTHROPIC_GOOGLE_CLOUD_PROJECT` to your project and `DESTINATION_ID` to the destination's `tdst_...` ID. The bearer token comes from Application Default Credentials through `gcloud`.

Don't send the `{}` as is, since a real update needs at least one field. For a rename, replace it with something like `-d '{"display_name": "Production traces"}'`. The name can be 1 to 255 characters, and `null` clears it. In a rename like this one, the fields you leave out keep their stored values.